**Bug or expected behavior? A decision guide for the assistant-ui Managed Agents quickstart**

Four symptoms can look like faults in the spreadsheet-analyst app in anthropics/claude-quickstarts (`managed-agents/assistant-ui`). Three are expected, and one calls for a code fix.

**Replies appear all at once.** This is expected when the organization lacks the streaming gate. Token previews (`event_deltas`) belong to the 2026-07-01 Managed Agents update and are switched on per organization. Previews are best-effort and never persisted, so the app follows the same code path without them, and everything else still works.

**The "thinking" indicator has no text.** This is also expected. The quickstart's README describes `agent.thinking` as a progress signal with no reasoning text in the current API. The app shows an empty reasoning part in assistant-ui's chain-of-thought group rather than inventing content, and the README tells developers not to promise streamed reasoning text.

**Upload chips show, but download chips do not.** The app lists files that the analyst writes to `/mnt/session/outputs/` with `files.list({ scope_id })`. That query parameter is newer than the rest of the API and has not reached every organization; there the call returns `400 unknown field scope_id`, which `session-files.ts` catches. The route and its membership check already follow the documented shape, so download chips will appear once the parameter is enabled for the organization.

**A reply to a custom tool returns a 400.** Check the event type. In Claude Managed Agents, a custom tool is answered with `user.custom_tool_result`. It never takes a confirmation, and `user.tool_confirmation` sent for one is rejected with a 400.